**Q: We run an in-house maintenance system nobody has heard of. My understanding is that Claude for Manufacturing will still take it rather than push us onto something else. True?**

True. When a user names a system the plugin has never heard of, its `onboarding` skill tells Claude to accept it, record it, run it on exports and give it a row in Step 12's connector options table. Claude is told never to steer the user toward one of the four supported connectors: Microsoft 365, Oracle NetSuite, Infor M3 and Autodesk Fusion. The table has the columns *System · What exists · Route · Next step*, with one row per named system outside those four. Onboarding only reports options and never connects; the plant chooses, and `custom-connector` does the work.